# Code review: a shutdown script for a self-hosted Claude Managed Agents upgrade on Kubernetes

A teammate proposed this script to open the maintenance window for an upgrade to 0.20.0:

```bash
kubectl -n cma-server scale deployment/cma-server --replicas=0
kubectl -n cma delete pod -l anthropic.com/role=sandbox
```

**The order risks data loss.** The window begins by stopping running work, and sandboxes have to stop while the server is still up. With the server gone first, sandboxes lose any memory store files that they haven't saved.

**Nothing drains the sessions.** Before any shutdown command, clients must stop sending messages. Someone then runs `ant beta:sessions list --status running`, in a separate terminal pointed at our server, until no session is running. A session that won't finish needs its agent interrupted.

**The dispatcher is missing.** It manages sandboxes, so scale it to zero and wait for it before deleting sandbox pods.

**The Deployment name is hard-coded.** A server's Deployment can be named `cma-onprem` or `cma-server`. Look it up by label, and treat empty output as a sign to check which cluster `kubectl` targets.

The revised version, with the drain done before the dispatcher step:

```bash
server=$(kubectl -n cma-server get deployment -l anthropic.com/role=server -o jsonpath='{.items[*].metadata.name}')
echo "$server"

kubectl -n cma scale deployment cma-dispatcher --replicas=0
kubectl -n cma wait --for=delete pod -l anthropic.com/role=dispatcher \
  --field-selector=status.phase=Running --timeout=2m
kubectl -n cma delete pod -l anthropic.com/role=sandbox

kubectl -n cma-server scale deployment/$server --replicas=0
kubectl -n cma-server wait --for=delete pod -l anthropic.com/role=server --timeout=90s
```

If there are several environments, the three `-n cma` commands repeat for each one before the servers stop, with the namespace as the only difference.